Copying habits from an older integration, a developer at a veterinary scheduling startup tried to append his Slack token to the server address in his agent's definition. The agent, written in Go, posts the next day's clinic roster to a channel.

Claude Managed Agents has a separate home for that token: a vault, which is a store of credentials created with `client.Beta.Vaults.New`. The agent's entry for an MCP server (the URL-based service supplying Slack's tools) carries no auth:

```go
MCPServers: []anthropic.BetaManagedAgentsURLMCPServerParams{{
    Name: "slack",
    URL:  "https://mcp.slack.com/mcp",
}},
```

He moves the token out of the address and into the vault with `client.Beta.Vaults.Credentials.New`, using a credential whose `MCPServerURL` is `https://mcp.slack.com/mcp`. Each session then picks it up by listing the vault in `VaultIDs` when `client.Beta.Sessions.New` is called. All of these calls sit in the Go SDK's beta namespace.